**Can I count on my `deny_reason` string reaching the user word for word?**

Usually, but not on every screen. When your AI security server denies a claude.ai upload through file checks (a beta feature for Claude Enterprise organizations), the member normally sees your `deny_reason` first and your organization's custom blocked prompt message after it. Some screens, and older versions of the apps, can show a general error instead, or no text.

There's a practical side effect for support staff to know about. The refused file isn't sent, and the member might need to remove it before the message they typed can go out.